# Exercise with solution: seeing which tools a Claude agent ran

**Problem.** A company has two agents. One is written in Python and calls `claude-sonnet-5-6` on Claude Models on Google Cloud (Google managed). The other is written in C# and calls `claude-fable-5-2` on Microsoft Foundry. Both use the tool runner, the Anthropic SDK component that runs tool uses, and neither uses OpenTelemetry. The engineers want to see tool executions in traces. Which feature fits, is it supported here, and what gets installed?

**Solution, part 1: the feature.** Use the Anthropic SDK's OpenTelemetry support. Besides a span (a record of one operation) for every request it sends, the SDK can emit one for every tool use that the tool runner runs.

**Part 2: models.** Both are supported. The list also includes `claude-sonnet-5`, `claude-sonnet-5-5`, `claude-fable-5`, `claude-fable-5-1`, `claude-opus-5`, `claude-opus-5-5`, `claude-opus-5-6`, `claude-haiku-5-5`, `claude-mythos-5`, `claude-mythos-5-1`, `claude-mythos-5-2` and `claude-mythos-preview`.

**Part 3: platforms.** The feature is stable on both. It is equally stable on the Anthropic managed variant of Claude Models on Google Cloud, on the Claude API, and on the AWS options: Claude Platform on AWS, Amazon Bedrock and Amazon Bedrock (bedrock-runtime).

**Part 4: installs.** Since OpenTelemetry is new to both agents, each runs two commands. The second adds the OpenTelemetry SDK with a console exporter for printing spans.

Python:

```bash
pip install --upgrade anthropic
pip install opentelemetry-sdk
```

C#:

```bash
dotnet add package Anthropic
dotnet add package OpenTelemetry.Exporter.Console
```